A shopping agent hosted by Anthropic on Managed Agents (beta) needs somewhere to send its storefront tool calls, while the commerce data stays on infrastructure that you run. In the `anthropics/commerce-agents` repository that role belongs to an MCP server built over a `StorefrontBackend`. With no backend of your own supplied, it answers from the retail example's mock storefront. The server is named storefront-mcp-server, and its directory is `shopping-agent/managed-agents/storefront-mcp-server/`.